**Q: Besides proxying, what routes does the claude-tag-wif-gateway-sample expose? How would the agent find out what's behind it?**

Two other routes exist in this Claude Tag sample gateway. `GET /list-services` is a discovery route that lets the agent learn at runtime what the gateway offers; the README calls it "one useful pattern for making a gateway discoverable to the model." The root path, reachable as `GET /` or `POST /`, answers a readiness probe. That probe does one narrow thing: it confirms that the caller's token is valid and maps to a principal in your system. Both routes are defined in `gateway/main.py`, together with the app factory and the proxy.